A moving company's quote assistant has a test suite built on a fake server that rejects any call without an `X-Api-Key` header. After an Anthropic SDK upgrade, the tests fail while real calls to Claude keep working.

The Anthropic SDK and `ant` CLI releases for API version `2026-10-21` carry the key in a different header:

```text
# Before
X-Api-Key: <key>

# After
Authorization: Bearer <key>
```

Real calls succeed because the Claude API takes a key in either header. The fake server is what is out of date, and it should check `Authorization` instead. The same review applies to anything else that reads or sets `X-Api-Key`: proxies, gateways, middleware and log filters. Where a proxy cannot be changed, the application can send the key in `X-Api-Key` itself. The SDKs' Foundry clients are an exception and send their key in `X-Api-Key`.